**Worked example: accounting for the Zoom SCIM2 API's 11 operations**

The Zoom Plugin, a Claude plugin in Anthropic's knowledge-work-plugins repository, includes a SCIM2 reference that reports 11 endpoint operations, 4 path templates and 2 tags for the Zoom SCIM2 API. An operation is a pairing of an HTTP method with a path, a path template is a path that may include a placeholder such as `{groupId}`, and a tag is the label under which operations are grouped. The totals can be checked by counting.

Start with the Group tag, which covers two templates. The collection path `/scim2/Groups` carries two operations:

```
GET  /scim2/Groups    groupSCIM2List      List groups
POST /scim2/Groups    groupScim2Create    Create a group
```

The single-group path `/scim2/Groups/{groupId}` carries three:

```
GET    /scim2/Groups/{groupId}    groupSCIM2Get       Get a group
PATCH  /scim2/Groups/{groupId}    groupSCIM2Update    Update a group
DELETE /scim2/Groups/{groupId}    groupSCIM2Delete    Delete a group
```

Two plus three makes 5, which is the figure that the reference gives for the Group tag.

The other two templates belong to the User tag. They are `/scim2/Users` for the collection and `/scim2/Users/{userId}` for one user, and the reference assigns 6 operations to that tag.

Adding the tags gives 5 + 6 = 11 operations. Adding the templates gives two for groups and two for users, or 4 in all. Both sums agree with the coverage numbers that the Zoom Plugin's reference reports.